`anthropic_actor` is the fixed `type` of the `actor` object on each `anthropic_access` event, which Access Transparency writes to the Compliance API Activity Feed when Anthropic personnel view covered content. The object never varies, and its `email_address` is always `null`, since the identity of the individual employee is not disclosed. The team that performed the access is reported separately, in the `accessor_department` string.

```json
"actor": { "type": "anthropic_actor", "email_address": null },
"accessor_department": "Safeguards"
```